Before approving a pilot, a procurement analyst asks a simple question: does anyone recognizable already run this agent-building workspace, and at what scale?

For Dust, the European platform where teams build and manage AI agents connected to their company's knowledge and tools, Anthropic's customer case study gives an answer. It names Datadog, Vanta and 1Password as examples of companies whose teams use Dust, and it says that teams at companies like these had together deployed more than 300,000 agents. The analyst should record the number as a combined total across those customer teams, not a count for any one company. It is also a figure from the time of the case study, so it reflects deployment as reported then.